**Q: Why can I still see last month's session transcripts in Claude Managed Agents? Doesn't ZDR apply?**

Sessions in Claude Managed Agents (beta) are stateful resources, so a transcript remains until you delete it. If you want old ones gone, delete them yourself.

As for zero data retention (ZDR), Managed Agents is not eligible. There is exactly one exception: self-hosted Managed Agents under Legacy ZDR. Both parts of that condition count, so running a self-hosted sandbox without Legacy ZDR does not qualify. The same terms hold when a worker in your self-hosted sandbox serves custom tools, which are tools that your own code runs on the agent's behalf.